An IT administrator is asked to make sure that one company-wide set of standards reaches Claude Code in every repository, without depending on each developer to copy a file or leave it switched on.

Anthropic's June 18, 2026 article on steering Claude Code describes a centrally managed CLAUDE.md for this. CLAUDE.md is the markdown file that gives Claude Code its instructions. For standards that must apply to every repository in the organization, with security policies and compliance requirements as Anthropic's examples, a centrally managed version can be deployed to developer machines via MDM or config management.

It can't be excluded by individual settings. That sets it apart from team files in a monorepo, which developers can skip with the `claudeMdExcludes` setting. The administrator writes the file once and distributes it through the company's MDM or config management tooling.